**Test setup**, the Claude Console check for Enterprise Frontier Safeguards (EFS) customer-owned storage on Amazon S3, never tries the setup's `review` role. EFS is in beta. Because of this gap, a pass says nothing about whether your AWS organization policy exception covers the callers named `anthropic-review-broker-`, a name prefix for IAM roles in Anthropic's AWS account.